Dan Shiebler is co-founder and CTO of Artemis, a cybersecurity startup whose protection platform is built on Claude. In Anthropic's case study on the company, he explained the thinking behind its design: "You can't bolt intelligence onto a fundamentally static architecture," he said. "You have to start over, with AI as the reasoning engine, not an add-on."